**Porting note: what a Managed Agents stream loop needs when the sandbox becomes self-hosted**

Teams that move Claude Managed Agents sessions to self-hosted sandboxes can keep most of their event loop. A `session.status_idle` event still says little until its `stop_reason.type` is read, because sessions idle in the middle of a turn: between parallel tool executions, or while waiting for a `user.tool_confirmation` or a `user.custom_tool_result`. The reason `requires_action` still normally means the agent wants one of those client events, and the client still answers it and remains in the loop.

The branch that changes is the unconditional `continue`. On a self-hosted sandbox, a worker claims work items, and a `requires_action` idle with nothing to answer signals that the worker failed the item it claimed. The client should therefore track unanswered calls. A call is pending if it is an `agent.tool_use` or `agent.mcp_tool_use` evaluated as `ask`, or an `agent.custom_tool_use`.

In this TypeScript version, `handle`, `hadPendingCall` and `reportWorkerFailure` are the application's own functions. `hadPendingCall` returns true when such a call was outstanding as the session went idle:

```ts
for await (const event of stream) {
  handle(event)
  if (event.type === 'session.status_terminated') break
  if (event.type === 'session.status_idle') {
    if (event.stop_reason.type !== 'requires_action') break
    if (!hadPendingCall()) reportWorkerFailure(session.id)
  }
}
```

The first idle check still exits on `end_turn`, `retries_exhausted` and `budget_reached`. The new line makes the failure visible, so the loop no longer waits silently and indefinitely. The report should point an operator to the worker host, where the typical cause, a memory-store mount error, is logged and nowhere else. After the host is fixed, `user.interrupt` re-queues the work.